# Self-test: configuration that depends on where Claude Code runs

Each question concerns one environment and one change from Claude Code's November 2026 releases.

**1. Which environment variable is for an autofs map root deeper than one folder below `/`, and on which system?**
`CLAUDE_CODE_AUTOMOUNT_ROOTS`, on Linux, where autofs mounts folders on demand. It accompanied a start-up improvement in 2.1.323 (November 12, 2026): when `/home` is an autofs map, Claude Code stopped looking up files in `/home` itself.

**2. On Windows, which places does Claude Code pass over when locating a program it launches itself, such as git?**
Relative PATH entries, UNC (network path) entries, and links onto a network share. Version 2.1.321 (November 9, 2026) introduced that rule, along with picking up PATH changes made in settings.

**3. What does this command do, and what happens if the file is edited?**

```bash
claude remote-control --settings ./shared.json
```

It applies `shared.json` to each session that `claude remote-control` starts. The `--settings <file>` option was added to the command in 2.1.321. After the file changes, new sessions don't start until `claude remote-control` has been restarted.

**4. A PostToolUse hook, one that runs after a tool call, substitutes its own text for the plan in ExitPlanMode's result. What does Claude read in a Cowork cloud session?**
The original plan. Version 2.1.321 took away a PostToolUse hook's ability to replace that plan in Cowork cloud sessions, and did the same for the answer to AskUserQuestion.